**Worked example: a US Letter report with docx-js**

Suppose a user asks Claude for a report as a Word file on US Letter paper. Anthropic's docx skill (`skills/docx/SKILL.md` in `anthropics/skills`) handles new documents with a script for docx-js, the `docx` npm package.

The script begins with `require('docx')`. No install comes first, because the skill describes the package as preinstalled and reserves `npm install docx` for when the require fails.

Page size needs attention next, as docx-js defaults to A4. Dimensions are given in DXA, a unit in which 1440 equals one inch:

```js
page: { size: { width: 12240, height: 15840 } }
```

Had the user wanted landscape, the same portrait numbers would be passed along with `orientation: PageOrientation.LANDSCAPE`, and docx-js would swap width and height internally.

Each heading level the report uses (`title`, `heading1`, `heading2` and so on) is styled in `styles.default`:

```js
heading1: { run: { font: "Arial", size: 32, bold: true }, paragraph: { spacing: { before: 240, after: 120 }, keepNext: true } }
```

The built-in styles set no font, no `before` or `after` spacing and no `keepNext`, so every level states them all. The font is required even with a document default, and the spacing even when it is 0. Headings use the built-in `HeadingLevel.*` so that they reach the table of contents; a custom heading style would be missing from it without `outlineLevel`.

Finally Claude renders the file and looks at it:

```bash
zip -d output.docx '*/' >/dev/null || true
python scripts/office/soffice.py --headless --convert-to pdf output.docx
pdftoppm -jpeg -r 100 output.pdf page
ls page-*.jpg
```

The first line removes the ZIP's folder entries, which have caused Word to refuse a file opened through a cloud co-editing service. For a twelve-page report the images run from `page-01.jpg` to `page-12.jpg`, since `pdftoppm` zero-pads to the width of the page count.